Five common traps serve as the test for newly generated research ideas in Anthropic's Bio-Research plugin. In numbered order they are (1) The Truffle Hound, (2) Applying Existing Tool to New System, (3) Jumping on the First Idea, (4) Too Many Fixed Parameters and (5) Too Few Fixed Parameters. The plugin's scientific-problem-selection skill places this critical review right after idea generation with its intuition pump prompts, making it Phase 3 of the Intuition Pumps workflow.